**A fallback model's role beyond the retried request**

The fallback model on Claude Platform is the model that takes over when the requested model declines a request. Its job is meant to continue past that one reply: subsequent turns of the conversation should go to it as well. If Claude Fable 5.1 refuses and `claude-opus-5` supplies the answer, the user's following messages belong on `claude-opus-5`. Server-side fallback arranges this through sticky routing, client-side fallback through its fallback state, and a retry written in your own code has to keep the conversation there itself.